Someone who tries `--resume` on a background session that is already running is told precisely which command to use, namely `claude attach <id>`. Claude Code started naming that exact command in the message with version 2.1.251. In the same release, `attach` was added to the help text alongside `logs`, `stop`, `respawn`, and `rm`, so all five appear in the output of `claude --help`.